**Q: Can I get the number of people entitled to Claude Science for just one RBAC group?**

Get Activity Summaries (`GET /v1/organizations/analytics/summaries`, Claude Enterprise) does not give a per-group figure. When you scope the response with `filter[]=rbac_group_id:{id}`, `science_entitled_user_count`, the number of users with a Claude Science seat entitlement at the daily snapshot, comes back null. Entitlement is org-wide and has no per-group analogue. To read the organization-wide number, send the request without the group filter. There is also a separate case where the key is absent and not null: the field is omitted from the response while the per-product breakdown is not enabled for the organization.